Someone whose remembered details sit in a different AI tool can bring them over to Claude, and someone who wants a backup or plans a migration can export what Claude has remembered. Anthropic's post "Bringing memory to Claude" points to instructions for both transfers. These options belong to the Claude app's memory feature, which retains a user's and their team's projects and preferences.